**Claude Design [standalone] capability**

"Claude Design [standalone]" is a capability in custom roles on Claude Enterprise plans. It lets members move or download projects from the standalone version of Claude Design, which closed on December 14, 2026. Its scope ends there. It has no control over Claude Design in conversations and the Artifacts tab, because that experience is governed by a different capability called Design, located under Artifacts.